A thinking block's `signature`, the encrypted full reasoning in a Claude API response, works across platforms, yet the block isn't reusable everywhere. One limit concerns accounts: blocks from some models function only in the account that produced them or in a linked account. The other concerns context: on models with preserved thinking, a block is tied to what precedes it, namely the system prompt, the tools and the messages.